# Margin notes on a destroy plan

An engineer was cleaning up a demo setup built with the Anthropic Terraform provider and annotated each organization resource before running `terraform destroy`.

**`anthropic_workspace`**: This is an archive, it is permanent, and the workspace's Developer API keys are archived along with it.

**`anthropic_service_account`**: Also a permanent archive, which includes its service account keys.

**`anthropic_federation_issuer` and `anthropic_federation_rule`**: Both are archived with no way back.

**`anthropic_telemetry_destination`**: This OpenTelemetry destination is deleted outright.

**`anthropic_workspace_service_account`**: The usual result is removal from the workspace. One of ours points at the organization's default workspace, where destroy does nothing beyond returning the account's role to `workspace_user`.

**`anthropic_federation_rule_workspace`**: The rule is disabled for that workspace. A shared rule of ours has `applies_to_all_workspaces` set to `true`, so it stays enabled there after this resource is gone.

**`anthropic_external_key`**: Destroy won't delete this encryption key configuration. The demo workspace uses the key, the attachment is one-way, and archiving the workspace doesn't free it, because an archived workspace still counts. The resource should leave the configuration through a `removed` block with `lifecycle { destroy = false }`, which ends Terraform's management of the key.

**Whole plan**: Some resources have deletion protection, and it's on unless someone changed it. While it's on, destroy ends in an error in place of the outcomes noted above.

**Still to look up**: The configuration holds one resource type that the Claude Platform docs don't describe. The Terraform Registry page for `anthropics/anthropic` lists every type the provider offers, and each reference page gives that type's arguments and attributes.